`sandbox.network.allowMachLookup` is a Claude Code setting that lists additional XPC and Mach service names the macOS sandbox may look up. It is an array of strings and is unset by default. Tools that communicate over XPC, such as the iOS Simulator or Playwright, need their services listed in it. Sandboxed commands can reach outside the sandbox to each listed service, and the sandbox doesn't confine what those services do for them.